**Reading sensitivity labels in an Inference hooks file frame**

Inference hooks let a Claude Enterprise organization run an AI security server, an HTTPS service that Anthropic calls for allow or deny verdicts. With file checks on (a beta feature), the server receives a file frame when a member uploads a covered file. The frame's `file.sensitivity_labels` object reports Microsoft Purview sensitivity labels, also called MIP labels, and its `type` takes one of four values.

`found` comes with `labels`, a list of 0 to 16 entries in no set order. An empty list means that Anthropic found no label. Each entry of `type` `"mip"` (Microsoft Purview Information Protection) carries `label_id`, the label's GUID in lowercase with no braces, and `entra_tenant_id`, the GUID of the tenant that the label names, written the same way. The tenant field is `null` when the label doesn't name exactly one tenant as a GUID.

`unreadable` puts the problem in the file: it can hold a label, but Anthropic couldn't read one. The `reason` is `encrypted`, `legacy_binary`, `damaged`, `too_large`, or `null` when nothing else fits.

`not_applicable` covers kinds of file that Anthropic doesn't read labels from, such as images and text files.

`not_checked` means that the read didn't happen or didn't finish. Its `reason` is `time_limit` (Anthropic waits 1 second for labels), `failed` (the read failed, was skipped, or gave an answer that Anthropic couldn't rely on), `not_supported` (the upload route doesn't read labels), or `null` when no other reason fits.

Only `unreadable` and `not_checked` have a `reason` field. A parser shouldn't look for one on `found` or `not_applicable`.